**Comparison: three clusters, three Claude WIF issuer setups**

An organization operates three Kubernetes environments and wants pods in each to reach the Claude API through Workload Identity Federation (WIF). Kubernetes natively signs OIDC JWTs for pods, called projected service account tokens, and on a self-managed cluster (kubeadm, k3s, OpenShift, on-premise) the API server is their issuer. Anthropic must be able to validate signatures, which means either a JWKS endpoint on the public internet over HTTPS on port 443, or keys fetched in-cluster and registered `inline`.

| Cluster | Issuer | JWKS setting |
|---|---|---|
| OpenShift, issuer publicly reachable | URL the cluster reports | `"jwks": {"type": "discovery"}` |
| k3s, issuer internal only | URL the cluster reports | `"type": "inline"` with pasted keys |
| kubeadm running SPIRE | SPIRE OIDC Discovery Provider | Follow the WIF with SPIFFE setup |

The k3s cluster works despite its private address because, with `inline` keys, Anthropic treats `issuer_url` purely as a value to compare with the token's `iss` claim and makes no attempt to connect to it. The cost is maintenance. If the cluster rotates its service account signing key, which is rare and usually tied to an upgrade, exchanges return a signature error until the team supplies the new JWKS.

The SPIRE cluster differs in kind, since its API server is not the issuer at all.

Should the organization later add AWS EKS, Google Cloud GKE or Azure AKS, the token mechanism stays the same and the issuer URL is the one the cloud provider manages.